# Monitoring guide: what an error log shows about Claude Haiku 5.5 thinking blocks

Thinking blocks hold the reasoning in a Messages API response and travel with the history in later requests. Three situations make a Claude Haiku 5.5 block unusable, and they differ in how visible they are.

| Situation | What the API does | Appears as an error? |
|---|---|---|
| The block is sent by an account that didn't produce it and isn't linked to the one that did | Removes the block before the model receives it, and the request succeeds | No |
| The conversation goes to Claude Haiku 4.5, which can't read the block | Drops the block from the request | No |
| `system`, `tools`, or an earlier message changed, so the prefix check fails | Might return a 400 error, and might not | Sometimes |

A count of failed requests therefore reveals nothing about the first two rows and only part of the third. Application-side records fill the gap.

**Account.** Compare the account making a request with the one that produced the conversation. A service that serves several customers from a single conversation store is exposed to this mismatch.

**Model.** Note each request that carries Claude Haiku 5.5 history to Claude Haiku 4.5.

**Prefix.** The prefix is everything sent ahead of a block. A Claude Haiku 5.5 block is valid only while the prefix is unchanged, which is why history should grow only at the end. This Python helper flags edits between two request bodies:

```python
def is_append_only(prev, new):
    n = len(prev["messages"])
    return (
        prev.get("system") == new.get("system")
        and prev.get("tools") == new.get("tools")
        and new["messages"][:n] == prev["messages"]
    )
```